A sector head reviewing forecasts has one recurring objection: analysts show her revenue estimates and upside and downside cases, but explain them in a paragraph or two. She wants to know how much explanation to expect in a report assembled by Claude.

The initiating-coverage skill, found in the equity-research plugin of Anthropic's financial-services repository on GitHub, sets word counts for both parts. Its Task 5 (Report Assembly) workflow tells Claude to write detailed projection assumptions of 2,000-3,000 words and a comprehensive scenario analysis of 1,500-2,000 words.

The workflow also says what belongs in them. Projection assumptions need product-by-product and region-by-region detail, and the scenario analysis needs specific parameters for the Bull, Base and Bear cases. Thin assumptions and vague scenarios both appear among the pitfalls that Claude is told to avoid.